**How to start using Claude on an old or regulated codebase, following etoro's CEO**

Yoni Assia is the founder and CEO of etoro, a trading and investing platform whose products have to hold up to regulators in multiple markets. In Anthropic's case study on etoro's 2026 work with Claude, he advised engineers who think their codebase is too old or too regulated to start small. His advice breaks into four steps.

1. Choose a single problem. Assia's words were "Start with one real bottleneck."
2. Give Claude the relevant context.
3. Ask Claude to map the system, propose changes and write tests.
4. Let engineers review, approve and own the result.

One etoro project shows a similar division of labor between an agent and people. The company's software architects had 577 repositories that needed to be matched to business domains and owners. Their agent, one of more than 20 that etoro built on Claude Code, carried out the mapping and built a program to verify it. It then sent each architect a message asking for a review of the results.

Assia regarded etoro's rebuild of its mobile app, finished in months instead of years, as a beginning. "Claude is changing more than how quickly we write code," he said. "It is changing how quickly we can learn, build and turn an idea into something real for our users."